**The Callback path setting in the MCP Inspector web client**

**Client Settings → OAuth Redirect → Callback path** changes the path on which the MCP Inspector web client handles its OAuth redirect. Once it is set, the web client both sends and listens on `<origin><path>` in place of the default `/oauth/callback` path. The setting is meant for a registration that lists a different path on the same origin, such as a Client ID Metadata Document that registers `/callback`. The value is saved as `oauthCallbackPath` in `client.json`.